# How to get a chart from an MCP tool with the Messages API (Python)

The MCP connector is a beta feature of the Claude Messages API. It connects a request to a remote Model Context Protocol (MCP) server with no separate MCP client. Some tools on such servers return images, such as charts or screenshots.

**1. Pick a server you trust.** A tool's image reaches Claude before your code has any chance to inspect it. The image can contain text meant to steer Claude, an attack called indirect prompt injection.

**2. Send the image-capable header.** Put `mcp-client-2026-11-21` in `betas`, and make it the only MCP beta header on the request. Replace the URL and token with those of a server that can draw a chart.

```python
import anthropic

client = anthropic.Anthropic()

response = client.beta.messages.create(
    model="claude-opus-5-6",
    max_tokens=4096,
    messages=[{"role": "user", "content": "Chart our revenue by quarter."}],
    mcp_servers=[
        {
            "type": "url",
            "url": "https://example-server.modelcontextprotocol.io/sse",
            "name": "example-mcp",
            "authorization_token": "YOUR_TOKEN",
        }
    ],
    tools=[{"type": "mcp_toolset", "mcp_server_name": "example-mcp"}],
    betas=["mcp-client-2026-11-21"],
)
```

With this header, `claude-opus-5-6` receives each image and the response carries it too, unless the API leaves that image out.

**3. Locate the result by type.** The response can open with `mcp_tool_listing` blocks, which record the tools a server returned, so search for the block whose `type` is `mcp_tool_result`. Every image in that block's `content` is a base64 `image` block, and `text` blocks can appear beside it:

```json
{
  "type": "mcp_tool_result",
  "tool_use_id": "mcptoolu_014Q35RayjACSWkSj4X2yov1",
  "is_error": false,
  "content": [
    { "type": "text", "text": "Revenue by quarter" },
    {
      "type": "image",
      "source": {
        "type": "base64",
        "media_type": "image/png",
        "data": "iVBORw0KGgoAAAANSUhEUgAA..."
      }
    }
  ]
}
```